**Q: The Managed Agents examples I get from Claude Code's `claude-api` skill leave the web tools off. I remember them differently. Is this a mistake?**

It's deliberate. With Claude Code 2.1.290, released on October 5, 2026, the Managed Agents examples in the `claude-api` skill changed in two ways. They began turning off the web tools unless the agent needs them, and they began using the `auto` permission policy. An example for an agent with no need for the web therefore has those tools disabled, while the examples don't turn them off for an agent that does need them.